Jonas, an operations engineer at a furniture maker, matches each non-human identity in the company's Claude API usage against the list of identities the organization has. One ID consumes tokens but has no match, so his join fails every night.

His data comes from the legacy Messages usage report, `GET /v1/organizations/usage_report/messages`, grouped by `service_account_id`. That field holds the ID of the service account that made the request. It can be an Anthropic-managed service account, such as one that runs Claude Managed Agents sessions, and the Service Accounts endpoints do not return those. An unmatched ID may therefore be one of them, and his job should tolerate it.

The join must also handle `null`, which appears when no service account made the request or when the report is not grouped by service account. New integrations should use `GET /v1/organizations/analytics/usage`.